**Progress updates: remedies when Claude writes too few**

For progress updates (beta on Claude Platform), Anthropic offers two remedies for low frequency. A developer can ask for the updates in the system prompt. Alternatively, the developer can follow the example titled "Reminding a quiet agent to send progress updates", which counts silent tool-calling steps and sends a turn-scoped system message requesting one. An update is a short note that a supported model, such as Claude Fable 5.1 or Claude Sonnet 5.6, writes in a `thinking` block just before a tool call.